**Why removing one helper upgraded another**

A team building a recipe app has a coordinator agent that delegates to a nutrition agent and a translator. They updated the translator weeks ago and the coordinator kept using the old one. Today they removed the nutrition agent from the top of the list, and the translator jumped to its newest version.

The Anthropic Terraform provider behaves this way for `predefined_agents` entries, the lists of agents available as subagents or to workflows, when an entry has only an `id`:

```hcl
{ agent = { id = anthropic_beta_agent.translator.id } }
```

Such an entry takes the agent's latest version at its first apply and keeps it when newer versions appear. Whenever its position in the list shifts, as when an entry above it is added or removed, it takes the latest again. For predictable results, add `version = anthropic_beta_agent.translator.version` to track the agent, or a literal `version` to pin it.